**`option.WithHeader` and `option.WithHeaderDel` for `X-Api-Key` in Go**

`option.WithHeader("X-Api-Key", apiKey)` sets the `X-Api-Key` header by hand in the Anthropic Go SDK. It matters in the release for Claude API version `2026-10-21`, which sends keys as `Authorization: Bearer`, when a proxy or gateway reads `X-Api-Key`. Pair it with `option.WithHeaderDel("Authorization")`, which stops a key found in `ANTHROPIC_API_KEY` from going out as well.

```go
client := anthropic.NewClient(
	option.WithHeader("X-Api-Key", apiKey),
	option.WithHeaderDel("Authorization"),
)
```